A university teaching assistant is setting up lab computers for a finance workshop. The machines were imaged some years ago with an older JavaScript runtime, and she wants to know what has to be in place before students try Anthropic's chat app for exploring financial data.

The Claude Financial Data Analyst quickstart, found in the claude-quickstarts repository, has two prerequisites. The first is Node.js 20 or later. That minimum comes from a dependency: version 1 of `@anthropic-ai/sdk`, the Anthropic TypeScript SDK used in the app's backend, requires it. Any lab machine on an earlier Node.js release therefore needs upgrading first. The second is a Claude API key, which the app needs for its Claude integration. The repository's main README says that people without a key can sign up for free at console.anthropic.com.